The director of a river conservation group usually starts a new proposal by opening an old one and pasting paragraphs around until it roughly suits the new funder. He would like a proper first draft built from what he already has.

Claude for Nonprofits, used in Claude Cowork, includes the `/grant-proposal-writing` skill for this work. It drafts either a letter of inquiry or a proposal. He shares three kinds of material: the funder's application guidelines, one or two past proposals, and the latest outcomes report. Claude bases the draft on those documents.

One check remains his job. Claude can make mistakes, so he goes through every figure in the draft and makes sure it matches the source that Claude cites for it.